**Is an effort sweep pointless if I can't compute a pass rate?**

It still has value as a cost-only run. An effort sweep runs the same Claude API tasks at several effort settings. Without an eval, you run the same matrix of configurations and leave out the pass-rate column. For each task, lay the outputs from each effort setting next to one another, so a person can see what changes and judge quality directly.

Two cautions apply. Say in the write-up that this was a cost-only run, and don't invent a grader to fill the missing column. Effort is a tradeoff lever, so with no outcome check the change itself remains an unapplied proposal.